The Account Intelligence Agent is a breakout exercise in Anthropic's `anthropics/agent-sdk-workshop` repository. Participants build a pre-renewal briefing agent for an account executive (AE). Before the AE joins a renewal call, the agent reviews the customer account, looking at its usage, its interaction history and any risk signals, and then tells the AE what they are walking into.